A team links its AWS account to its Anthropic organization for Amazon Bedrock, then later sets up Claude Platform on AWS in that account. An AWS account link covers both platforms, but the later setup brings a new Claude Platform organization with it. The action that connects this organization to the team's own, after verifying the account once more, is called a refresh. The team can't undo the resulting link on its own and should check for reasons to wait beforehand. In the Verification Portal, **Refresh** is offered only for accounts linked through the "Link a cloud account" steps.